**Q: New to administering a Claude org from Go. Is there a typed client for things like service accounts and rate limits, or is it all HTTP by hand?**

There is SDK support. On August 26, 2026, the Admin API arrived in the Go SDK, along with Python, TypeScript, C#, Java, PHP, Ruby, and the `ant` CLI, under `client.beta.organization`.

That release covered organization info, members, invites, workspaces and workspace members, API keys, rate limits, service accounts, workload identity federation issuers and rules, and customer-managed encryption keys. Both things you named were included.

Some endpoints were left out and remained curl-only: usage and cost reports, plus the Claude Enterprise user-management and analytics endpoints. Plan on direct HTTP calls for those.